Managed Agents resources configured through the Anthropic Terraform provider (beta) put four kinds of material into Terraform state as plain text: agent system prompts, custom tool schemas, memory content, and skill files written with the `content` argument, which holds text inside the configuration. Two kinds of value are excluded. Vault credential secrets and a deployment's GitHub repository token are write-only arguments, meaning that Terraform sends them to the API and never stores them in state or plans.